So that a new Operations Command Center dashboard does not start with an empty trend, the run that creates it stores history from multi-day exports. Each production day fully covered by the planning, production and downtime exports gets its own record. Partial coverage is flagged with `data_complete: false`, so the trend displays a gap and the day is not mistaken for a poor one. This back-fill happens once, and subsequent runs record just their own production day. It is part of the `morning-plant-pulse` skill in Anthropic's Claude for Manufacturing plugin.